A research software developer must choose column headers for a table built from nested lab data whose field names are full of hyphens. He wants names that follow a consistent rule.

The flattening guide of the instrument-data-to-allotrope skill, part of the Bio-Research plugin in Anthropic's knowledge-work-plugins repository, sets a convention for tables flattened from ASM (hierarchical JSON): snake_case, meaning lowercase words joined by underscores, with descriptive suffixes. Hyphens turn into underscores, so `viable-cell-density` becomes `viable_cell_density`. A `.value` field becomes the suffix `_value`, which may be omitted if it is obvious. A `.unit` field becomes the suffix `_unit`. The guide's naming table also renames `measurement-time` to `measurement_datetime`.

Its cell-counting example shows the rule applied: the number is stored in `viable_cell_density`, with `_value` left off, and the unit in `viable_cell_density_unit`.